**I hit Ctrl+C to stop the agent and it carried on**

*My Claude Managed Agents session started doing the wrong thing, so I pressed Ctrl+C in `ant beta:sessions connect`. When I checked later it had kept working. Bug?*

That's the intended behavior. In the terminal view, Ctrl+C only detaches your terminal, and so does Ctrl+D on an empty input line. The session itself keeps running either way. The key that interrupts a running agent is Esc, which sends a `user.interrupt` event.

You haven't lost sight of what happened while you were away. Run the command again with the same session ID and it loads the session's full history, after which you can press Esc if the agent is still running. The command requires `ant` CLI version 1.32.0 or later.